**What a no-delete policy does and does not stop on Claude Platform on AWS**

A team using Claude Managed Agents on Claude Platform on AWS wants a developer role that can build and edit but not destroy. Its plan is to withhold every AWS IAM action (namespace `aws-external-anthropic`) whose name starts with `Delete`. The plan works for whole resources and leaves gaps below them.

**Stopped.** Environments, vaults and memory stores follow one layout: `POST` on the collection creates, `GET` on it lists, and `GET /{id}`, `POST /{id}` and `DELETE /{id}` get, update and delete. Without `DeleteEnvironment`, `DeleteVault` and `DeleteMemoryStore`, the role cannot remove them. Without `DeleteWebhook`, it cannot call `DELETE /v1/webhooks/{id}`.

**Still allowed through Update actions.**

- `UpdateSession` authorizes `DELETE /v1/sessions/{id}/resources/{id}` together with the two `POST` routes on session resources. `DeleteSession` plays no part, and reading those resources is `GetSession`.
- `UpdateMemoryStore`, which the role needs for creating and editing memories, also authorizes `DELETE /v1/memory_stores/{id}/memories/{id}` and `POST /v1/memory_stores/{id}/memory_versions/{id}/redact`. `DeleteMemoryStore` guards only the store itself. Browsing memories or their versions takes `GetMemoryStore`, since `ListMemoryStores` does not cover them.

**Separate decisions.** Archiving through `POST /{id}/archive` has its own actions (`ArchiveEnvironment`, `ArchiveVault`, `ArchiveMemoryStore`), so the team must choose whether to grant them. The same goes for `RotateWebhookSecret`, the action behind `POST /v1/webhooks/{id}/regenerate_signing_secret`. A role with `CreateWebhook`, `ListWebhooks`, `GetWebhook` and `UpdateWebhook` manages webhooks but cannot regenerate a signing secret until that action is added.